**Python setup for a US or EU multi-region endpoint**

Routing Claude requests among regions in the United States or the European Union takes one argument in the Anthropic Python SDK. On Claude Models on Google Cloud (Google managed), the multi-region identifiers are `"us"` and `"eu"`, and the chosen one goes into the `region` parameter of the `AnthropicVertex` client, imported from `anthropic`. This example targets the US:

```python
from anthropic import AnthropicVertex

project_id = "MY_PROJECT_ID"
region = "us"  # Multi-region identifier: "us" or "eu"

client = AnthropicVertex(project_id=project_id, region=region)
```